An automated dependency scanner blocks the nightly build of a municipal parking-permit chatbot. It has found a package called `httpx2`, one character away from the familiar `httpx`, and reports it as a possible typosquat, meaning a lookalike name registered to trick people into installing it. The team had just upgraded to the `anthropic` Python SDK 1.x.

The package is legitimate. In 1.x the SDK's HTTP layer moved from `httpx` to `httpx2`, so `httpx2` is the SDK's own HTTP dependency. It is the maintained fork of `httpx` by that library's original author, Pydantic publishes it, its repository is `github.com/pydantic/httpx2`, and its version line is 2.x.

Reviewers and supply-chain scanners tend to flag unfamiliar names like this one. Whoever introduces `httpx2` into a project should therefore add one provenance line with those details to the upgrade notes, which gives the person clearing the alert something concrete to check.